An analysis can go wrong before any arithmetic is done: it may answer the wrong question or one open to another reading, draw on the wrong tables or time range, exclude part of its population by accident, define metrics unclearly or differently from stakeholders, or compare periods, cohort sizes and contexts that are not comparable. Those five risks are what Claude examines under question framing, data selection, population definition, metric definitions, and baseline and comparison, the methodology review in the validate-data skill of Anthropic's Data Analyst plugin.